Ingrid manages Windows endpoints for a university department. She changed which SSH client Claude Desktop should use an hour ago, and staff who left the app open keep asking when it will take effect.

The timing depends on where the `sshTransport` value for SSH remote sessions comes from:

* **Windows registry**: an open app applies the change at its next configuration check.
* **Bootstrap server or Enterprise Admin Console, value `builtin`**: an open app applies it once two configuration checks in a row return it.
* **Bootstrap server or console, any other value**: it applies, at the latest, once the app has been reopened and has downloaded the configuration.

Ingrid sent `system-openssh` from the console, so the third case is hers. A host that is already connected keeps its client until the connection drops, which can take days.